**Q: Was MCP's move to pull-request-based proposals contested? Any security concerns raised in it?**

A: The vote was unanimous. The Model Context Protocol Core Maintainers accepted SEP-1850 (PR-Based SEP Workflow, a process proposal created 2025-11-20) in a Discord poll with 8 yes, 0 no and 0 absent. It moved SEPs, the project's proposals, from GitHub Issues to markdown files in the `seps/` directory, numbered after their pull requests.

On security, the proposal states that it brings no new considerations beyond the standard code review process for pull requests. SEP-1850 now has Final status and is preserved as a historical record of the design as accepted, so changes made after finalization aren't reflected in it.